**Q: Which env vars exactly get removed from a plugin's or repo's `headersHelper` in Claude Code?**

Two groups are removed when a repository or plugin supplies the command that generates an MCP server's headers. The first is every variable whose name looks like a credential, such as a name containing `TOKEN`, `SECRET`, `PASSWORD`, `KEY`, or `AUTH` in either letter case. Both `ANTHROPIC_API_KEY` and `MY_REGISTRY_TOKEN` match, so both disappear, and a lowercase name is caught too. Git's `GIT_CONFIG_KEY_<n>` variables are the exception: they contain `KEY` but stay.

The second group is a fixed list of credential variables whose names don't follow that pattern, such as `ANTHROPIC_CUSTOM_HEADERS`. A helper affected by this removal should read its credential from a file or a credential store.